To put a PNG or raw pixel data on screen from a Claude Code mod, in the terminal or in the Desktop app, the element to use is `Image`. The neighboring picture elements in a mod's interface cover other cases: `Svg` draws an SVG document in the Desktop app and the VS Code extension, and `Raster` is a grid of colored character cells that the terminal draws. When a terminal can't show the picture, the user reads the dimmed `alt` text of the `Image` instead.